**Looking for a `fast_mode` group in the rate limits API so I can cap it per workspace. Can't find one.**

Fast mode limits are set on a `model_group`, as two additional limiter types. `fast_itpmca` is input tokens per minute, cache-aware, and `fast_otpm` is output tokens per minute. Send them to the Set Workspace Rate Limits endpoint with the model group's `rate_limit_id`, using a body like this:

```json
{
  "limits": [
    { "type": "fast_itpmca", "value": 100000 },
    { "type": "fast_otpm", "value": 20000 }
  ]
}
```

One condition applies: the endpoint accepts these types where the Rate Limits API list endpoints show them for your organization, so list your limits first and check that they appear. The call needs Admin API credentials and is not available on Claude Platform on AWS.